`content`, the field that holds an input message's material in the Claude Messages API, takes either a single string or an array of content blocks, where each block has a specific `type`. A string is shorthand for an array with one block of type `"text"`. The rule also covers messages in a Message Batch request's `params`. These two messages are equivalent:

```json
{"role": "user", "content": "Hello, Claude"}
```

```json
{"role": "user", "content": [{"type": "text", "text": "Hello, Claude"}]}
```